Claude Duet, the proactive agent for work from Anthropic, can help with tasks at different levels of complexity. At the simple end is administrative work such as managing a calendar. More complex examples that Anthropic named in its December 10, 2026 announcement are building dashboards, creating financial or sales forecasts, and prototyping web apps. Anthropic framed this range as talking through goals big and small.